An operations assistant at a travel agency has just hooked the company's short-link account up to Claude. Before the sales team starts using it, he wants to check that the sign-in took effect and see which workspaces show up.

The Linkly connector for Claude, which connects Claude to the Linkly link-management and analytics platform, includes three tools that sit outside its link, analytics, domain and webhook groups. They are `list_workspaces`, `ping` and `test_authentication`. Going by their names, `test_authentication` relates to his first concern, since the connector authenticates by signing in with Linkly via OAuth, and `list_workspaces` relates to his second, since the connector's work takes place within an authenticated Linkly workspace. The remaining tool in this group of three is `ping`.